At a bicycle-rental startup, a developer is comparing ways to let Claude query a fleet-maintenance server that has no public address. The comparison template his team reuses for every vendor has a row for HIPAA status. He notices that traffic to the server is encrypted and is tempted to write "yes" for that reason.

The option under review is MCP tunnels on Claude Platform, a research preview that connects a workspace to private Model Context Protocol (MCP) servers for use from the Messages API or Claude Managed Agents. The correct entry is "Not eligible": MCP tunnels are not eligible for HIPAA. That status stands even though the tunnel carries encrypted traffic and Cloudflare, the transport provider, cannot read MCP request or response payloads. If the template also has a row for zero data retention, the answer there is the same, since tunnels are not eligible for it either.